**Connect, retrieve, gate, persist: the MongoDB Atlas pattern**

The Claude Cookbook MongoDB Atlas pattern for Claude Managed Agents consists of four parts.

1. Connect through a credential-safe data path, which keeps the MongoDB secret on the developer's side.
2. Retrieve with pipeline builders for vector search, full-text search, a hybrid of the two fused by reciprocal rank fusion (RRF), and graph traversal.
3. Gate risky decisions behind `requires_action`, the native pause in which the session waits for a human.
4. Persist decisions, an append-only audit trail and AP2 receipts in the cluster the agent retrieves from.